"Let's start with keeping everything and tighten it next year," suggested Rafael, an operations manager planning Claude for his consulting firm. His consultants expect to build up months of client research in chats and projects.

That plan has a hidden cost. In Claude Enterprise, the retention window is the organization-wide period after which conversation content is deleted automatically, counted from a chat's last message and from a project's last update. Shortening the window later erases history that members built up under the old one, and deleted content doesn't come back. A consultant's dormant project that falls outside the new, shorter window would be gone.

The better sequence is to agree on the window once, before members accumulate work under a number that will be changed. Rafael should get the figure approved by the owner of the data-governance policy and set it ahead of rollout.